**How to archive a Managed Agents agent**

A developer who wants to archive an agent in Managed Agents sends a POST request to that agent's path with `/archive` added at the end, that is `/v1/agents/{agent_id}/archive`. For an agent whose ID is `agent_011CZkYpogX7uDKUyvBTophP`, the request line reads:

```
POST /v1/agents/agent_011CZkYpogX7uDKUyvBTophP/archive
```

The Claude API reference names this operation Archive Agent and files it among its beta endpoints.